The cold-start-interview skill, part of the commercial-legal plugin in Anthropic's claude-for-legal repository, covers AI/ML training rights in its playbook portion. It describes this as "the fastest-moving clause in SaaS contracts right now" and says that every vendor has a default. The skill's warning follows from that: a contracts team that has no position of its own on AI/ML training rights will end up with the vendor's default.